**Q: Claude Cowork is just another chat window where I ask questions and then do the task myself, right?**

No. Claude Cowork connects to a user's desktop and files for end-to-end task completion, so people can hand work over to Claude. Anthropic's guide "Deploying Claude across your organization" labels this stage of AI at work, dated 2026, "Delegate to Claude." The ask-questions, get-answers pattern you describe is what the guide associates with Claude in 2023, under the label "Collaborate with Claude." The guide presents Claude Cowork as the desktop counterpart to the agent capability that Claude Code gave developers at the command line in 2025.